**Tailoring Claude's sales analysis to one company**

A CRM such as HubSpot holds deals and pipeline numbers, but it may not capture everything that matters to a business. To get analysis fitted more closely to the company, a Claude.ai user can supply the missing information alongside the CRM connection. Uploading a quarterly sales goals document as a file is one way to give Claude that added context before it writes the sales report.